**Fine-grained tool streaming**

Fine-grained tool streaming is part of message streaming in the Claude Messages API. It streams a tool's input to the client as Claude writes it, without the server first buffering and checking the JSON. One qualification concerns strict tools, whose inputs are made to follow the tool's JSON Schema: on models later than Claude 5.5, a strict tool's input can arrive in larger parts or all at once.